A treasury analyst at a Swiss manufacturer wants a rates overview for Switzerland with five years of history, and he is unsure what he has to type and what he can skip.

The `/macro-rates` command in the LSEG Financial Analytics Plugin, found in Anthropic's anthropics/financial-services repository, declares its arguments this way:

```
<country e.g. US> [timeframe e.g. 5Y]
```

Only the country is required. The example country codes are US, DE, GB, JP and CH. The timeframe sets how far back the historical series reach; it is optional, and when it is left out the default is 3Y. Naming specific indicators of interest is optional as well.

Because he wants more than the three-year default, he gives both values:

```
/macro-rates CH 5Y
```

Typing `/macro-rates CH` alone would give him three years of history.